To find out how long a skill-creator run took in wall clock time, look in the run's directory. The executor's timing is stored as `executor_start`, `executor_end` and `executor_duration_seconds`. The grader's timing is stored as `grader_start`, `grader_end` and `grader_duration_seconds`. Three more fields, `total_tokens`, `duration_ms` and `total_duration_seconds`, complete the record. The file holding these values is `<run-dir>/timing.json`, one of the JSON files defined for skill-creator in the anthropics/claude-plugins-official repository. The grader part of the example file reads:

```json
"grader_start": "2026-01-15T10:32:46Z",
"grader_end": "2026-01-15T10:33:12Z",
"grader_duration_seconds": 26.0
```